Setup instructions that a customer-support agent sends through its ticket-reply tool look broken. A bullet says "run this command," the command sits flush left beneath it, and the next bullet starts what renders as a new list. The developer has been patching the text with regular expressions.

The cause is a formatting habit of Claude Opus 5.6. When a bullet ends with a quote or a code block, the model can leave that block unindented, which splits the list. In Anthropic's testing, this was most common when the model wrote messages through a tool, as this agent does. One system prompt line addresses it:

```text
When a quote or code block belongs to a bullet, indent it under that bullet so the list stays one list.
```

With this text, lists stopped splitting in Anthropic's testing. It should go into new conversations, since editing a system prompt mid-conversation can return a 400 error.